The `3-statement-model` command is part of the financial-analysis vertical plugin in Claude for Financial Services, Anthropic's `anthropics/financial-services` repository on GitHub. Its definition lives in `plugins/vertical-plugins/financial-analysis/commands/3-statement-model.md`, and its front matter carries this description:

```yaml
description: Fill out a 3-statement financial model template
```

The body of the file instructs Claude to do two things: load the skill named `3-statement-model`, and populate a 3-statement financial model. According to the repository's README, its agents draft analyst work product, such as models, for review by a qualified professional.